The auto-paginating iterator, available in every Anthropic SDK, walks through Claude Managed Agents (beta) list results by following the `next_page` cursor. How it is reached depends on the language. Python and TypeScript let you iterate the list result directly, as in this Python loop:

```python
for session in client.beta.sessions.list():
    print(session)
```

The other SDKs provide the iterator through a separate method, and looping over their plain list result covers only one page.